Which issuer should a new SPIFFE federation rule point to when several are registered for the Claude API? Read the trust domain in the IDs the rule matches, the `<trust-domain>` portion of `spiffe://<trust-domain>/<path>`, and choose the federation issuer that owns those IDs. The pairing matters because signing keys and the OIDC Discovery Provider are separate for every SPIRE trust domain. The binding is expressed by putting that issuer's `fdis_...` ID in the rule's `issuer_id` field.